An administrator at an engineering consultancy changes the default availability for a whole marketplace of plugins. Most of them follow, but a cost-estimating plugin keeps its old behavior. Months earlier, a script had given that plugin its own company-wide value.

This is expected in the Plugins API, which is offered to Claude Enterprise organizations only. A plugin created through the API inherits the default installation setting of its marketplace. Once an organization-wide value is set on the plugin, that inheritance stops.

The change is reversible. Removing the organization-wide setting puts the plugin back on the marketplace default. Removal uses the endpoint below with a `write:plugins` key, aimed at the organization-wide setting:

```
DELETE /v1/organizations/plugins/{plugin_id}/installation_settings/{target}
```

The plugin's `organization_installation_preference_inherited` field shows whether the value comes from the marketplace's default.